An IT team that wants to protect a Claude app on iPhones and iPads can do so regardless of who owns the hardware: company-owned devices and employee-owned devices are both covered. The tools for this are Intune app-protection policies and Microsoft Entra Conditional Access. The app that accepts these protections is Claude for Intune, which Anthropic announced as available on October 5, 2026.